**The client's `approved` set**

An `approved` set is a record, kept by the client, of the call IDs that it allowed. In a Claude Managed Agents session with async tools (the agent keeps going while calls run), a Python client checks it before running a custom tool call whose `evaluated_permission` is `"ask"`. A call outside the set isn't run, even if an `allow` confirmation appears in the events; it gets an error result.

```python
approved: set[str] = set()

# inside a try block whose except sends an error result
if call.evaluated_permission == "ask" and call.id not in approved:
    raise PermissionError("this client didn't approve the call")
```